During a design review, Kenji proposes a compromise for three little-used protocol features his SDK supports: keep them alive as optional add-ons instead of retiring them. The features are Roots, Sampling and Logging in the Model Context Protocol (MCP), and the add-on route would be MCP's extensions mechanism, defined in SEP-2133.

SEP-2577, the MCP proposal created on 2026-04-14, considered that route and chose deprecation instead. The extensions mechanism specifies that unless an extension is provided, implementations must behave as if it is not present. The three features were already implemented in many clients and servers, so SDKs would have needed that absent-by-default logic retrofitted into existing code, and across multiple protocol versions. The proposal judged this complex and error-prone. Kenji drops the plan to rewrap the features as extensions and leaves his current implementation in place.